No cleanup code is needed to stop a recurring reminder from stacking up in a Claude Messages API tool loop, and pruning old copies is the wrong move. Each new `user` message, including one with only tool results, hides every reminder that precedes it, so the model gets just the copies after the most recent user message. The older entries stay in `messages` untouched. That holds for reminders sent with `role: "system"` and `clear_at: "next_user_message"`, called turn-scoped system messages (beta, header `mid-conversation-system-clear-at-2026-08-21`).